# The field information file in the research-agent pdf skill

A fillable PDF contains form fields that can be set to values. In the pdf skill of the research-agent demo, part of the repository anthropics/claude-agent-sdk-demos, the script `extract_form_field_info.py` describes those fields in a JSON list:

```
python scripts/extract_form_field_info.py <input.pdf> <field_info.json>
```

## Basic properties

The basic entry has four properties. `field_id` is a unique ID for the field, `page` is the 1-based page number, `rect` is the field's bounding box, and `type` is one of four strings: "text", "checkbox", "radio_group" or "choice".

## Coordinates

The `rect` array is ordered [left, bottom, right, top] and expressed in PDF coordinates, in which y=0 is the bottom of the page. To learn what a field is for, Claude examines PNG images of the pages, and the skill's FORMS.md instructs it to convert these PDF coordinates to image coordinates when doing so.

## Properties that depend on the type

| Type | Extra properties | Meaning |
|---|---|---|
| "checkbox" | `checked_value`, `unchecked_value` | The values that check and uncheck the box |
| "radio_group" | `radio_options` | A list of choices, each with a `value` that selects it and a `rect` for its radio button |
| "choice" | `choice_options` | A list of choices, each with a `value` that selects it and the display `text` |

Radio options and multiple choice options differ in their second property. A radio option records the bounding box of its button, while a choice option records the text displayed for it. In both cases the field is set to the option's `value` to select it.